A maintenance planner at a stamping plant wants Claude to read her plant's asset records, but the software vendor offers no connector of its own. She asks whether she should go hunting online for something a hobbyist has built.

Under the custom-connector skill in Anthropic's Claude for Manufacturing plugin, that search is not her job. The skill works down a seven-tier access ladder, and Tier 2 is a community or third-party MCP server, a connector written by someone other than the vendor. The instruction to Claude is "Search for it; do not tell the customer to." Claude is to query the public MCP registries and the vendor's community with the tools the session has, then report the hits marked community and unverified.

If the session has no search tool, Tier 2 is reported as not checked, with that reason, and the ladder moves on in the same turn.